**Get External Key and Delete External Key**

Get External Key and Delete External Key are beta endpoints of the Claude API that act on one external key config, identified in the path by `{external_key_id}`. Get External Key retrieves a single external key config in the caller's organization by ID. Delete External Key deletes an external key config. The path is identical and the HTTP method selects the action:

```
GET /v1/organizations/external_keys/{external_key_id}
DELETE /v1/organizations/external_keys/{external_key_id}
```